Sequential workflows are agent workflows that use predetermined control flow with defined execution paths. Anthropic's "Building Effective AI Agents" guide says this makes transitions between agents predictable, which is ideal for repeatable processes like document approval chains or compliance checks. The guide adds that they provide clear audit trails and deterministic behavior, so they are well suited to regulatory environments where process consistency and traceability are critical.